**Telling which Claude Code app sent a request through an LLM gateway**

Operators of an LLM gateway can find out which Claude Code app a request came from by reading the request's `metadata.user_id`. Since version 2.1.346 (December 11, 2026), that field has included the app's name, unless `CLAUDE_CODE_ATTRIBUTION_HEADER=0` is set, in which case the name is omitted. The piece of `metadata.user_id` that carries the app name is called `cc_entrypoint`.